**curl command for listing a tunnel's certificates**

*Just want a working curl to list the certs on a Claude API tunnel.*

This calls the List Tunnel Certificates endpoint, with your tunnel's ID (`tnl_...`) in `$TUNNEL_ID` and your API key in `$ANTHROPIC_API_KEY`:

```bash
curl https://api.anthropic.com/v1/tunnels/$TUNNEL_ID/certificates \
    -H 'anthropic-version: 2026-10-21' \
    -H 'anthropic-beta: mcp-tunnels-2026-06-22' \
    -H "Authorization: Bearer $ANTHROPIC_API_KEY"
```

The key is sent as a bearer token in the `Authorization` header. Don't remove the `anthropic-beta` line: the Tunnels API is in research preview, requires that header, and may change without a deprecation period. With no query parameters, the command returns up to 20 certificates per page and leaves out archived ones.